CLAFTS, short for Claude Drafts, is an application that lives inside Gmail and uses the Claude API to draft replies to customer emails. Jared Sires of Anthropic created it with Claude Code although he had no coding experience, and it took multiple iterations. The replies it writes wait in his drafts folder, where he finds them ready for review at the end of the day. Anthropic described the tool in an article dated June 5, 2026.